In the Anthropic Terraform provider (`anthropics/anthropic`, in beta), typed API objects become HCL maps keyed by their type. The Claude API's `{"type": "auto"}` is written `{ auto = {} }`. An agent toolset's `configs` list uses keys too, with each entry named after the tool it configures:

```hcl
default_config = { permission_policy = { auto = {} } }
configs = [
  { web_fetch = { enabled = false } },
]
```

Because of this convention, Claude API request bodies shouldn't be copied into Terraform configuration, since the shapes can differ.